A biotech program manager is assembling slides for a review meeting. She has found a table of scores for known proteins in a design toolkit's repository and wonders whether she can present them as laboratory results.

She cannot. The table is in `backtests.md` of Binder Gauntlet, the miniprotein binder design skill in Anthropic's anthropics/life-sciences GitHub repository, and every value there is computed: structure-predictor confidence, plus descriptors calculated from sequences and structures, for public reference proteins only. The page states that nothing on it is a binding, expression, stability or safety measurement, and that no reference protein was assayed for it. It also contains no design from any session. If she wants output from real runs, it lives in `example-run/` and `evals/`, never on the back-tests page.